Synthflow is a plugin listed in the Claude plugin marketplace. It connects Claude Code to the Synthflow AI voice-agent platform, and the connection runs through an MCP server that Synthflow hosts. MCP, the Model Context Protocol, is the means by which Claude reaches an outside service's tools. Because Synthflow hosts the server, the plugin points Claude at that hosted endpoint. Alongside the connection, the plugin includes skills for reviewing calls and auditing agent prompts, and a connector for searching Synthflow's documentation.